**I heard that Anthropic's Python SDK 1.0 doesn't use httpx for its requests any more. Is that right, and what replaced it?**

That's right. In Python SDK 1.0, Anthropic moved the SDK's HTTP layer, the part that sends requests and receives responses, from httpx to httpx2. Anthropic describes httpx2 as "a maintained, API-compatible fork" of httpx. One consequence needs attention: tracing or mocking tools built on httpx, such as OTel, Sentry or respx, stop seeing SDK traffic without any error unless you call `httpx2.alias_httpx()` at startup.